**Q: How does Claude look up comparable trials? And does it get the complete inclusion and exclusion rules, or do I have to paste those in?**

Add the Clinical Trials connector, which lets Claude search ClinicalTrials.gov. There Claude can read each trial's full eligibility criteria, so you can ask it to compare your own criteria with those of the similar trials it finds and cite each trial's NCT number.

The connector is part of the required setup for drafting a clinical trial protocol with Claude, together with the sample Clinical Trial Protocol skill. Searching published studies is the job of a different connector, PubMed, which is optional for protocol drafting.